Diego teaches sales workshops, and his lesson-planning projects in Claude vanished when he switched to a new computer. His administrator had copied his data over. She noticed that the app showed the wrong organization name, searched the computer for a profile that could cause it, and found none.

Diego's employer uses Claude Desktop on third-party (3P), with devices configured through the Enterprise Admin Console. After a copy, the account menu at the bottom of the sidebar should show the same organization as on the old device. When it shows another name, the administrator first looks for a managed profile that keeps the device off the admin console.

Since no such profile exists here, the next step is Diego's. He opens the account menu, chooses his employer's organization, and signs in if Claude Desktop asks. He keeps the old computer, where his data remains, until the move is finished.